# Worked Example: An Approval Card in a Zoom Chatbot

Suppose a team builds a chatbot on the Zoom Chatbot API that posts a request as a message card, so that a reviewer can approve it, reject it or open a related ticket. The design below applies the pattern from `skills/team-chat/examples/button-actions.md` in the Zoom plugin, which is part of Anthropic's knowledge-work-plugins repository on GitHub.

The team starts by naming the actions. The Zoom plugin's example recommends stable action IDs for routing button clicks, and its three sample IDs fit this card:

| Button's purpose | `value` |
|---|---|
| Approve the request | `approve_request` |
| Reject the request | `reject_request` |
| Open the ticket | `open_ticket:123` |

Next, the app sends the card. Its three buttons go in `actions.items[]`, and no two share a `value`, since the pattern calls for each button's `value` to be unique.

The reviewer reads the card and clicks the reject button. According to the example, buttons in message cards send a webhook when clicked, meaning a request to an endpoint that the app provides. Zoom therefore sends `interactive_message_actions` to the app's webhook.

The app's handler, the code behind that webhook, now routes on the button's `value`. It finds `reject_request` and runs the team's rejection logic. Had the reviewer clicked the approve button, the handler would have seen `approve_request` and taken the approval path, while a click on the third button would have been routed by `open_ticket:123`.

All three clicks follow the same sequence: a card sent with unique values, `interactive_message_actions` delivered by Zoom, and a routing decision made from the `value`.